**How do I reply when a turn mixes my tool with an unfinished server tool call?**

*Okay, so Claude asked for my client tool and, in the same response, there's a `server_tool_use` block without a result. I figured I'd return my result, add a note like "please continue", and maybe trim the tools list. Sound right?*

Skip both the note and the trimming. On the Claude API, your next user message should hold only the `tool_result` blocks for the client tools (the ones your code runs), and the request should carry the same `tools` array as before. If Claude called the server tool directly, the API executes it on that request, and the next response opens with its result block. Text placed after your results ends the turn early, and for a directly called server tool the request then fails with a 400 error.